`claude-opus-5-5` is the model ID of Claude Opus 5.5, which Anthropic launched on September 22, 2026 for long-running agentic coding and knowledge work. Its launch specifications were:

- Context window: 1M tokens
- Max output: 128k tokens
- Thinking: adaptive thinking, always on
- Price: $4 / $20 USD per MTok (million tokens)

For comparison, Claude Opus 5 was listed at $5 / $25 USD.